# Deciding what to do after each turn of a streaming TypeScript tool runner

In the Claude TypeScript SDK, the beta tool runner (`client.beta.messages.toolRunner` with `stream: true`) yields one message stream per turn. After `await messageStream.finalMessage()`, the application can inspect `message.stop_reason`, the field that says why the turn ended, before any tool executes. The right action depends on that value and on whether the message holds a tool call, tested with `message.content.some((b) => b.type === "tool_use")`.

| `stop_reason` | Tool call present? | Action |
|---|---|---|
| `tool_use` | yes | Continue, so the runner executes the tool. |
| `pause_turn` | yes | Continue. From `@anthropic-ai/sdk` 0.121.0 the runner resumes paused turns on its own. |
| `refusal` | either | Break out of the loop and run none of the turn's tools. |
| `end_turn` | yes | Break without executing the call. |
| `max_tokens` | yes | Throw an error that is not retried. |
| `max_tokens` | no | Do nothing special. |

A refusal gets strict treatment because it can interrupt a `tool_use` block while its input is half written.

The `end_turn` row covers model fallback. After a fallback, a message that ends normally may still include the tool call written by the model that refused, and that call should not run.

The two `max_tokens` rows differ because of what was cut. A shortened tool input may still satisfy the tool's Zod schema, so validation cannot be trusted to block it. The general rule is to stop whenever a tool call comes with a stop reason other than `tool_use` or `pause_turn`. A shortened text answer needs no such guard: the runner finishes its loop and hands back the truncated text as the final message.